Three flags appear in a typical `ant beta:sessions create` call, the `ant` CLI's way of opening a Claude Managed Agents session: `--agent` takes the agent ID, `--environment-id` takes the environment ID, and `--title` sets a title. Both the agent and the environment must already exist.

```bash
ant beta:sessions create \
  --agent agent_011CYm1BLqPXpQRk5khsSXrs \
  --environment-id env_01595EKxaaTTGwwY3kyXdtbs \
  --title "Summarization task"
```

JSON comes back, and among its fields are the session's `id` (for instance `session_01JZCh78XvmxJjiXVy3oSi7K`) and its `status` (for instance `"running"`).